**Briefing: Acting on Zoom Webhook Payloads**

This briefing is for developers whose service receives Zoom webhook events and then calls Zoom in response. It draws on the API Architecture guide in the rest-api skill of the Zoom plugin, a partner-built Claude plugin in anthropics/knowledge-work-plugins.

**Recording links need a token.** The `download_url` values that arrive in webhook payloads, like those in API responses, are generated dynamically and require authentication. Two methods exist. The recommended one sends a Bearer access token in the Authorization header. The other is for webhook-triggered downloads and sends the `download_access_token` from the payload as the Bearer token:

```bash
curl -L -H "Authorization: Bearer DOWNLOAD_ACCESS_TOKEN" \
  "https://zoom.us/rec/archive/download/xyz"
```

**The link may redirect.** A download URL can return HTTP 301 or 302, so the client must always follow redirects. The `-L` flag in the command above does this for curl. Node.js `fetch` takes `redirect: 'follow'` and Python's `requests.get` takes `allow_redirects=True`, and both libraries already follow redirects by default.

**Meeting IDs may not match.** A Zoom user can create a meeting with their Personal Meeting ID, abbreviated PMI. The API response for such a meeting contains a unique meeting ID, yet webhook events about it still reference the PMI. A service that stored only the ID from the response will see a different identifier in the event. For PMI-based meetings, the guide says to use the PMI when passing IDs to API endpoints.